**Q: Some of our machines run an older Claude Desktop. Can I deploy the `remoteFileDownloads` policy now and update them later?**

Reverse the order: update all devices to Claude Desktop 5.1231.0 or later, then deploy the key through device management. On earlier versions for Windows and Linux, a profile or policy containing `remoteFileDownloads` can turn off other settings, and those include your inference provider or bootstrap keys.

Deploying early also gains nothing on those machines. Versions before 5.1231.0 don't read the value, and they offer at most what `limited` allows for downloads from an SSH host or WSL Code session: `.pdf`, `.docx`, `.xlsx`, and `.pptx` files up to 25 MiB, images up to 10 MiB, and text files up to 1 MiB.